A contractor has inherited a museum's exhibit-research agents, which run on self-hosted Claude Managed Agents on Kubernetes. He has to roll back an upgrade but doesn't know what the previous team's server Deployment is called, and he has been guessing names.

The server carries the label `anthropic.com/role=server`, so he can look the name up and store it in a shell variable:

```bash
server=$(kubectl -n cma-server get deployment -l anthropic.com/role=server -o jsonpath='{.items[*].metadata.name}')
echo "$server"
```

Later rollback commands use the variable, as in `deployment/$server` for stopping the servers and `job/$server-migrate` for reading the migration log.

If `echo` prints nothing, he should check that `kubectl` points to the right cluster before going further.